**Support thread: a Java application loses its MCP server after a model change**

*Developer:* We switched a Java application from Claude Opus 4.8 to Claude Opus 5.6, and Messages API calls that use the MCP connector now fail with a 400 error. One server is called `localhost:8080`, and another is called `example-mcp`.

*Support:* Claude Opus 5.6 rejects some MCP server names, and `localhost:8080`, which contains a colon, is one of them. Your second server is fine: short names built from ASCII letters, digits, hyphens and underscores need no change. The same break affects moves from Claude Opus 5.5, 5, 4.7, 4.6, 4.5 and 4.1, and from Claude Sonnet 5.5 and 5.

*Developer:* We have a third name that fits neither description. How do we know?

*Support:* Try it in a test request. If Claude Opus 5.6 refuses it, the 400 error spells out the naming rules.

*Developer:* Where does the new name go?

*Support:* When a conversation starts fresh, two places: the `mcp_servers` list, which the Java SDK calls `mcpServers`, and `tools`.

*Developer:* Some users are halfway through long chats, and we resend their history.

*Support:* Those need one more edit. Every `mcp_tool_use` block that you send back records the server in `server_name`, which is `serverName` in Java, and that value has to change as well. Rewriting it modifies earlier turns of the conversation, so you might have to drop the failing blocks from those requests.